Requesting structured output that follows a JSON schema can be done two ways on the beta methods of the Anthropic Python SDK v1. The helper `beta.messages.parse()` accepts a class such as `Order`, generates the schema and parses the reply. For `beta.messages.create()`, `beta.messages.count_tokens()` and batch request params, where v1 removed `output_format`, the schema is nested under `format` inside `output_config`.

```python
# Before (0.x)
client.beta.messages.create(
    ...,
    output_format={"type": "json_schema", "schema": Order.model_json_schema()},
)

# After (v1)
client.beta.messages.create(
    ...,
    output_config={"format": {"type": "json_schema", "schema": Order.model_json_schema()}},
)
# or
client.beta.messages.parse(..., output_format=Order)
```